A founder has two features on her roadmap. One works with audio while a Zoom meeting is running, and the other turns years of stored recordings into text. She hopes that one Zoom product can do both.

The partner-built Zoom plugin in anthropics/knowledge-work-plugins separates the two jobs. Its Scribe troubleshooting guide, "Common Drift and Breaks", gives this routing:

```
file/storage transcription -> scribe
live meeting media -> rtms
```

Scribe is the choice for files and stored media, and RTMS is the choice for live meeting media. The guide lists two symptoms of having chosen the wrong product: trying to use Scribe for live in-meeting media, and trying to use RTMS for offline archive transcription.

Following that guardrail, the founder's in-meeting feature belongs on `rtms` and her archive of recordings belongs on `scribe`.